**Does streaming matter at the gateway layer, or can we sort that out after cutover?**

Handle it first. A model gateway in front of a self-hosted Claude Managed Agents server has to pass on streamed replies as they arrive. If it doesn't, long replies can fail. Configure this on the gateway before you restart your servers with the new inference settings.

Streaming is one of three gateway behaviors to set at that stage. The second is thinking: in Claude API requests, forward the whole `anthropic-beta` header and the `thinking.block_binding` field. The third is caching: add no `cache_control` breakpoints under the default provider, and at most one under the `gateway` provider.